Before a Zoom app on a smart TV, kiosk or IoT device can use device codes to get a user's authorization, the Device Authorization Flow must be enabled in that app's settings. According to the Zoom plugin's OAuth flows guide in anthropics/knowledge-work-plugins, the setting that does this is the feature flag called "Use App on Device".